**In a Claude Managed Agents session with async tools, the agent has a half-finished script with calls outstanding. If I interrupt, does the script carry on in the background?**

Not on the threads the interrupt reaches. With async tools in Claude Managed Agents (beta), the agent calls its tools from scripts that it writes. Sending `user.interrupt` stops the agent, and it also ends the unfinished scripts on those threads and closes their calls.

```python
client.beta.sessions.events.send(
    session.id,
    events=[{"type": "user.interrupt"}],
)
```

This Python call returns once the event is queued, and the interrupt can take longer to apply while tool calls are running. Closed calls matter if a person is reviewing one of them for approval, since the call may no longer be open when they decide. Workflow runs behave differently from scripts: an interrupt ends none of them.